**How is AI Fluency for Scientists organized? I'd like the outline before committing.**

The Claude Academy course AI Fluency for Scientists (beta) is divided into six sections, in this order:

1. Lay the groundwork
2. Give AI the context and goals it needs
3. Build good habits for working with AI
4. Learn to work agentically
5. Find the edge of Claude's evolving capabilities
6. Set benchmarks for the progress that matters to you

It opens with planning how you'll collaborate and what data you are comfortable sharing, moves through context and seven working habits, and then covers handing over whole workflows. The last two sections test how far AI can go today and give you a repeatable way to measure new models on your tasks.